Uploading Virtual Background files for a Zoom group means sending POST to `/groups/{groupId}/settings/virtual_backgrounds`, the operation `uploadGroupVB`; DELETE on that path is `delGroupVB`. The same pair of actions exists for an individual user at `/users/{userId}/settings/virtual_backgrounds`, where POST is `uploadVBuser` and DELETE is `delUserVB`. Both pairs are part of the Zoom Users API, and both appear in the endpoint inventory that the Zoom plugin in anthropics/knowledge-work-plugins keeps for that API.